Two listings followed by one removal loop make up the procedure for clearing local git branches that were deleted on the remote, the ones marked [gone]. Claude is told to begin with `git branch -v` to spot the [gone] branches, to continue with `git worktree list` to see which worktrees have to go, and only then to run the bash loop that removes worktrees and deletes branches. This sequence is what the `clean_gone` command in the commit-commands plugin of anthropics/claude-plugins-official prescribes.